An empty desktop greets the first test run at a beekeeping cooperative. The developer asked Claude to look up honey prices online and put them in a spreadsheet, but the sandbox he built has a screen, a panel and nothing to open.

Applications are one of the parts that a sandbox for Claude's computer use tool (`computer_toolset_20260801`) includes. They are Linux programs installed ahead of time, which Claude uses to complete tasks. Examples are Firefox, LibreOffice, text editors and file managers.

For this job, the fix is to preinstall Firefox for the price lookup and LibreOffice for the spreadsheet, with a file manager and a text editor if the task involves moving files or keeping notes. Claude then operates them through screenshots and mouse and keyboard actions, each carried out by the cooperative's own application.